`depth` is an optional Number field inside `find_one_by` on the `anthropic_beta_bedrock_memory` data source of the Anthropic Terraform provider. It sets how far below `path_prefix`, the path filter in the same attribute, to list memories. The default of `0` lists every memory below the prefix. A value of `1` lists only the direct children, and deeper memories are then grouped into `memory_prefix` items.

```hcl
find_one_by = {
  path_prefix = "/notes/"
  depth       = 1
}
```